An analytical chemist works in short bursts between instrument runs. Her jobs are modest, and she is tired of waiting for Claude to reload her data after each break, which can happen because Claude Science runs code in the cloud by default and may clear data in memory when a chat is idle.

For smaller jobs, she can run code on her own computer through the Claude desktop app, which keeps data loaded longer. On Enterprise, the admin has to turn this on first. On a Mac or Windows PC, the code runs by default in a virtual machine, separate from her other software and from files she hasn't added, which helps protect the computer. For GPU work or other large jobs, remote compute such as an HPC cluster is the fit.